Claude Haiku 4.5 is the single model with interleaved thinking in beta on Microsoft Foundry (hosted on Azure), through the Messages API. Interleaved thinking means that Claude reasons between tool calls, and Claude Haiku 4.5 does it only with the deprecated extended thinking plus the beta. Claude Opus 4.5 is absent from the Azure-hosted list, although it has the beta on Microsoft Foundry (hosted on Anthropic).